**Q: Why does Claude Models on Google Cloud (Anthropic managed) want two services turned on? I assumed the googleapis one was enough.**

The two do different jobs, and each project that makes calls needs both of them.

- `claude.googleapis.com` is the service that serves the API for Claude Models on Google Cloud (Anthropic managed). It also defines the IAM permissions. Without it, your calls fail.
- `anthropic-managed-claude.cloudpartnerservices.goog` is the Google Cloud Marketplace service. Its role is to attribute the project's usage to your subscription.

In short, the first handles requests and permissions, and the second ties what the project consumes to the subscription you purchased. The requirement applies per project, so enable the pair on every project that calls the API.